**Q: I'm new to the Zoom plugin for Claude. Does it give any examples of what you'd actually build with Zoom inside an Electron app?**

Yes. The Zoom plugin lives at `partner-built/zoom-plugin` in Anthropic's knowledge-work-plugins GitHub repository, and its Meeting SDK Electron skill has a page called "High-Level Scenarios" (`high-level-scenarios.md`). That page sketches four kinds of desktop app. The first is a desktop internal meeting client, and the second is a compliance-focused recorder assistant. A support operations dashboard comes third, and an AI-assisted desktop meeting copilot completes the list. Each scenario is a short outline of how users get into the meeting and which SDK controllers or modules do the work once they are there.